One million issues caught per month, and over a billion lines of code reviewed each month: these are the scale figures that Anthropic's case study reported for an AI code review company using the Claude Agent SDK. The company behind those numbers is Greptile, which builds agents that examine pull requests so that engineering teams can find bugs and anti-patterns before shipping to production.